Traces from a campus IT helpdesk agent on Claude Opus 5 show it looking up the same account again before each reply and writing paragraphs about a password reset. The answers are right, but the invoice is high. Its prompt, tuned for an older model, says "verify twice" and "be maximally thorough."

Instructions that a newer Claude model follows too literally cost money. In Anthropic's support-desk evaluation, removing "verify twice" cut Claude Opus 5's cost per ticket, and removing "be maximally thorough" cut it almost as much. Such lines produce extra tool rounds and extra writing with no gain in accuracy.

The fix is to remove the blanket demand or narrow it. In Anthropic's example, `/claude-api prompt-audit` in Claude Code replaced a verify-twice rule with a single re-fetch and confirmation of figures before a refund or escalation is submitted.